**Ask rules have no flag, so `/tui` declines**

A platform engineer, Oskar, has a hook that makes Claude Code check with him before certain commands run. When he tries to leave the fullscreen display with `/tui default`, Claude Code refuses and gives this reason:

```text
ask-before-running rules with no command-line form
```

Switching renderers restarts the Claude Code process, and Claude Code passes rules back to the new process as `--allowed-tools` and `--disallowed-tools`. No command-line flag exists for ask rules, which prompt before something runs. When a permission update from a hook or an SDK caller has added ask rules alongside the rules passed back through those two flags, Claude Code shows `Cannot switch renderers in this session` and changes nothing.

Oskar runs `/tui default` in a session started without those ask rules, and Claude Code saves the `tui` setting there.